Getting a service and attaching a delegate takes two lines per channel in the Contact Center iOS examples of the partner-built Zoom plugin. The delegate property carries the channel's name: the chat service has `chatDelegate`, the video service has `videoDelegate`, and the scheduled callback service has `scheduledCallbackDelegate`. For scheduled callbacks, the pair of lines is:

```swift
let scheduled = ZoomCCInterface.sharedInstance().scheduledCallbackService()
scheduled.scheduledCallbackDelegate = self
```

Chat and video follow the same shape with `chatService()` and `videoService()`. All three accessors are called on one singleton, `ZoomCCInterface.sharedInstance()`.